An associate at a buyout fund has a partner meeting tomorrow and wants a grid showing how a target company's returns shift when the deal assumptions move. The private-equity vertical plugin in Anthropic's GitHub repository anthropics/financial-services has a slash command for this job: `/returns`. It is defined in `commands/returns.md`, and its front matter reads:

```
description: Build IRR/MOIC sensitivity tables
argument-hint: "[company or deal parameters]"
```

IRR is internal rate of return and MOIC is multiple on invested capital. The argument hint tells the associate what to type after the command: a company or the deal parameters. The repository's README states that its agents draft analyst work product for review by a qualified professional and do not make investment recommendations, so the associate remains responsible for verifying the tables.